**Can Claude Code do the AWS KMS key setup for me? I'd prefer not to click through it all by hand.**

Yes. Claude Code can set up customer-managed encryption keys (CMEK), the feature that lets Claude Platform or Claude Enterprise use a key you hold in AWS KMS. Enter this in Claude Code:

```text
/claude-api help me configure a customer-managed encryption key with AWS KMS
```

The work you're asking for covers creating the KMS key, giving Anthropic access to it, and putting it to use in Claude. One exception applies: an organization whose Claude Console sidebar shows **Account managed by AWS** uses the separate CMEK setup for Claude Platform on AWS.